**Q: The Zoom plugin's OAuth skill has a `RUNBOOK.md`. I assume the agent-skill standard requires every skill to ship a runbook like that?**

No, it isn't required. The OAuth 5-Minute Preflight Runbook in the partner-built Zoom plugin for Claude (in the anthropics/knowledge-work-plugins GitHub repository) describes itself as an operational convention. It is recommended, but it is not a required skill file.

The file that the runbook names as the agent-skill standard entrypoint is `SKILL.md`. It adds that `SKILL.md` also serves as a navigation convention for larger skill docs. So the two files have different standing: `SKILL.md` is the standard way into a skill, and `RUNBOOK.md` is an optional checklist for catching common Zoom OAuth failures before deep debugging.